Building clinical applications without an extensive coding background is something healthcare professionals are doing with Claude Code and Claude Cowork, Anthropic says. Two physicians it points to are Dr. Michał Nedoszytko and Dr. Graham Walker. Both appear in a webinar that promises insights and concrete examples of how to get started, titled "Claude Code for Healthcare: How Physicians Build with AI."